**Q: Claude Tag federated token lifetime? And how much clock drift should my gateway tolerate?**

A Claude Tag federated agent access token expires 10 minutes after it's issued, and that moment is in the `exp` claim. It becomes valid 15 seconds before issue, which the `nbf` (not before) claim records. Your gateway should check `exp` and allow up to 60 seconds of clock skew when it does. Also confirm that the gateway's own clock is right. Time is one of the standard token checks, alongside audience, issuer, signing keys, and subject, so it's worth confirming when your gateway answers 401 or 403 to every request from Claude.